**Q: When Anthropic's Small Business plugin onboards someone whose CRM isn't supported, is Claude supposed to suggest CRMs by name?**

No. The plugin's onboarding skill, `smb-onboard`, in the GitHub repository anthropics/knowledge-work-plugins, has a happy-path example file with pass criteria, a checklist that a good session should meet. For Branch B, where the owner uses an unsupported tool, the checklist says Claude should name the function it needs, "a CRM and your inbox", rather than a platform. It should then ask what the owner already uses and never name a CRM vendor unprompted. In the sample dialogue Claude asks, "What do you use for a CRM?", and the owner, Dev, is the one who brings up Pipedrive.